**History disappears after a gateway URL change**

Users whose administrator points the add-in at a new gateway URL stop seeing their earlier chats, and the same happens with a different Foundry resource, Google Cloud project, or AWS account. Returning to the old connection brings them back, with two limits. Each Office app keeps 50 conversations, hidden ones included, so the oldest are removed as new ones are saved. Outlook conversations are lost if the user signs out to make the change. This is connection matching, which Claude for M365 applies in third-party platform deployments that have no Claude account sign-in.